**Reaching an outside service without forwarding tokens**

Priya is building a Model Context Protocol (MCP) server that reads users' GitHub repositories. Her shortcut is to forward the token the MCP client sends her to the outside service, or else to have the client fetch an extra token and hand it over.

Both designs are token passthrough, and MCP proposal SEP-1036 (URL Mode Elicitation, created 2025-07-22, status Final) rejected both because of the security concerns documented in MCP's Security Best Practices. What fits instead is URL mode elicitation: Priya's server sends an `elicitation/create` request with `mode: "url"`, a `url`, an `elicitationId` and a `message`, and the user authorizes in the browser, bypassing the client.

SEP-1036 is a historical record of the accepted design, so Priya should confirm requirements against the current MCP specification.